**`input_match` on a `tool_used` grader for build and test checks**

A `tool_used` grader in Claude Code's `claude plugin eval` checks that a tool was called, and when its `input_match` option names a command, the grader asserts that this command ran. It forms one part of checking that a build or test passed inside an eval run. The other parts are a prompt that asks Claude to run the build or test and write the outcome to a file, and a grader that evaluates that file.